Seeing `404` in your terminal while creating an agent on a self-hosted Claude Managed Agents server does not mean the step failed, provided it comes with the warning `could not determine the organization and workspace`. That output is normal when the server is your own, and the agent gets created once the warning has printed. The `ant` CLI command that behaves this way is `ant apply --yes quickstart-agent.md`, which builds the agent from a Markdown file.